Before handing his MacBook back, a statistician remembers typing a long question he never sent. He asks the support desk which folder might still hold it, since the hidden folder in his home directory doesn't seem to be the place.

He ran the Claude Science desktop app in its own window, and on macOS that mode uses an additional location:

```
~/Library/Application Support/Claude Science
```

The folder holds window settings, logs, and the window's page storage, which includes unsent message drafts. It applies when Claude Science opens in its own window on a Mac. The support desk should count it alongside the app's data folder when listing what the app left on the machine. The standalone app has closed, Claude Science is now in Claude, and his saved work can be added at claude.ai/move-claude-science.